**How a plugin source's location changes the validation result**

Marketplace validation in the Plugins API for Claude Enterprise treats a plugin source according to where it lives. A source on GitHub outside the marketplace repository is read without credentials by both `validate_repository` and `validate_archive`. If it is private, it shows as not found, as does a private repository given to `validate_repository`, and the report may carry `marketplace_repo_sign_in_required`. A source on any other host is left unfetched until the marketplace really synchronizes; in the report that plugin normally receives the warning `marketplace_validate_source_not_checked`.